**What the Fountain–Anthropic collaboration offers Fountain's customers**

The collaboration between Anthropic and Fountain, a frontline workforce management platform, gives Fountain's customers a way to apply Claude to their frontline staff. Anthropic's case study names Clear and Sweetgreen among those customers. It lists three uses: automating high-volume hiring, streamlining onboarding, and improving retention of frontline workers.